**MCP resource**

A resource, in the Model Context Protocol (MCP), is data identified by a URI, such as `config://app/settings`. It differs from a tool in how it is used: a tool is called, while a resource is read. The host browses the resources a server makes available and decides which of them to load into context. The `build-mcp-server` skill in Anthropic's `mcp-server-dev` plugin describes resources this way in its reference on resources and prompts.